**Datarails FinanceOS in Claude: that's a tool for developers, right?**

No, the stated audience is finance staff. The Datarails FinanceOS listing on Claude's plugin marketplace says the connector is "Built for FP&A teams, controllers, and CFOs who want their numbers at their fingertips." FP&A stands for financial planning and analysis. Those three groups are the only users the listing names. The listing also describes the way of working as asking questions in plain language about the company's actuals, budgets, forecasts and business metrics, with the answers coming from the company's live finance tables.